**Q: What does Vibe Prospecting claim about the quality of its data?**

The plugin's own listing in the Claude marketplace makes the claim in one sentence: "Vibe Prospecting provides fresh and compliant B2B data through a complete enrichment hub." B2B means business-to-business, and the data in question is about companies and professionals. Two qualities are asserted there, that the data is fresh and that it is compliant. The sentence also names the channel, a "complete enrichment hub," which is the listing's term for how the data is delivered. These descriptions are the Vibe Prospecting listing's statements about its own product, and they should be attributed to it when repeated.